Adspirer Marketing Analytics is a plugin in the Claude marketplace, made by Adspirer. It provides marketing and advertising analytics from within Claude, and it does so through Adspirer's hosted Analytics MCP (Model Context Protocol) server. The analytics are read-only, and the plugin's marketplace listing states of the plugin: "It never changes your accounts."